Gabriel administers a shared repository where teammates keep adding skills, the packages of extra instructions and executable commands that extend Claude Code. Some skills include shell commands of their own, and he currently reads every skill file by hand to see what might run.

Claude Code has a hook event for this moment. Hooks are handlers that run automatically at lifecycle points, and `PreSkillShellCommand` fires before a skill's injected shell command runs. A hook on this event can block that command. Gabriel registers his checking script in the project's `.claude/settings.json`:

```json
{
  "hooks": {
    "PreSkillShellCommand": [
      {
        "hooks": [
          {
            "type": "command",
            "command": "\"$CLAUDE_PROJECT_DIR\"/.claude/hooks/check-skill-command.sh"
          }
        ]
      }
    ]
  }
}
```